Hannah, a data analyst, wants to know which model wrote the answer Claude just posted in her team's Slack channel. She would also like to adjust how Claude behaves in that channel, and she has been scrolling through Slack's menus looking for both.

Both are in the footer under the reply. In Claude Tag, which is Claude working in a Slack workspace, the footer under each reply names the model that handled it. Hannah can choose a different model herself, and admins set the default model for each channel. In a channel, the footer also carries a **Configure** link, which she opens to tailor how Claude works in that channel.

The link doesn't appear everywhere. Replies in DMs and in org-shared channels have no Configure link, so its absence there is expected.